Rafael, a tenant administrator at an engineering consultancy, has a fresh Entra registration for Claude and an empty permissions list. Staff want Claude to read their mail, calendars, files, and chats, and he needs the exact scope names.

The local Microsoft 365 connector in Claude Desktop on 3P uses delegated Microsoft Graph permissions on its own dedicated Entra app. Rafael goes to **API permissions → Add a permission → Microsoft Graph → Delegated permissions** and adds the scopes that the connector will request. The default scopes are:

- `User.Read`
- `Mail.Read`
- `Mail.Read.Shared`
- `Calendars.Read`
- `Calendars.Read.Shared`
- `Files.Read.All`
- `Sites.Read.All`
- `Chat.Read`
- `OnlineMeetings.Read`
- `offline_access`

Adding them is not the last step. He then selects **Grant admin consent for** his organization so that the permissions are approved.